**Does my agent phrase the question it puts to the advisor in Claude Managed Agents? I'd like to log it.**

It doesn't. In Managed Agents (beta), the platform composes the input for each consultation with the advisor, the model that the session's primary thread turns to for guidance. Since the agent sends nothing, the session's event stream contains no `agent.thread_message_sent` event for the consultation.

You will meet that event type in one place, and it can mislead you. When you list the events of the advisor's own thread, named `anthropic.advisor`, an `agent.thread_message_sent` event appears there, but it holds the advice going back to the agent. On the session stream, the same advice shows up as `agent.thread_message_received`.